A shopper with a fixed budget and an event to prepare for can receive a coordinated set of items that fits the amount, and the same holds for a room or a trip. Someone who only describes a need gets a catalog search, a comparison of finalists, a shortlist, and a recommendation. The conversation itself renders UI components for the cart, order status, plans, comparisons, and products. All of this comes from the shopping agent in Claude for commerce, an open-source blueprint for commerce agents on Claude.